# Decision guide: can this application use Claude's server-side `fallbacks`?

Server-side `fallbacks` come in two forms, the value `"default"` and an array. Whether either is usable depends first on the platform.

## Step 1: identify the platform

- **First-party Claude API:** the feature is in beta, and this is the only platform where support is confirmed. Continue to step 2.
- **Claude Platform on AWS:** support is unconfirmed, because the feature's docs page does not name this platform. Use the SDK middleware for fallbacks instead.
- **Microsoft Foundry, Amazon Bedrock or Google Cloud Vertex AI:** not supported. Call the first-party API for this feature or design a different approach.

## Step 2: match the beta value to the form

| Form | `server-side-fallback-2026-07-01` | `server-side-fallback-2026-06-01` |
|---|---|---|
| `"default"` | Yes | Not listed |
| Array | Yes | Yes |

The `2026-07-01` value serves both forms. An application that sends the `2026-06-01` value for an array must update it when switching to `"default"`.

## Step 3: check neighboring features if the platform may change

Moving away from the Claude API affects more than fallbacks.

- On **Claude Platform on AWS**, fast mode is unsupported. Cache diagnostics are unconfirmed for the same reason as fallbacks and need a test before the application depends on them.
- On **Microsoft Foundry**, task budgets remain available in beta. Cache diagnostics and thinking block-binding controls are both unconfirmed, and cache diagnostics should be tested there first.
- On **Vertex AI**, cache diagnostics are missing, task budgets are in beta, and fast mode is limited to a few models.
- On **Amazon Bedrock**, fast mode, cache diagnostics and task budgets are all unsupported.